**We've got a pile of approved marketing copy but nobody has ever pinned down what our "voice" actually is. Is there anything in the Brand Tone Skills - Automations.app plugin that can work it out from what we've written?**

The skill for that is brand-voice-audit, and voice discovery is one of the uses its listing names. Per the description in the Claude marketplace, brand-voice-audit takes approved brand writing samples and audits them. It identifies the voice traits that recur across the samples, the language patterns in them and any inconsistencies. The listing also says the skill separates observed evidence from guesses, so what the samples show is kept apart from what is only supposed. It belongs to the set of 12 skills in Brand Tone Skills - Automations.app.